**Q: Someone who's leaving had our server API key. How do I pull up their schedules, plus anything they might have made with the key? Self-hosted Claude Managed Agents.**

List scheduled deployments twice, changing the `created_by_ids[]` query parameter.

For the person's own deployments, pass their subject from your identity provider, percent-encoded. For those created with the server API key, the subject is `server`:

```
created_by_ids[]=server
```

Review that second list, since the person had the key. Both requests need two betas, `managed-agents-2026-04-01` and `self-hosted-2026-12-01`. Without both, the server lists everyone's deployments, so confirm the creator on each result before archiving anything.